Cost and usage reports for Claude Enterprise changed their timing on December 22, 2026: certain costs that used to appear only once a month had closed began appearing while the month was still in progress. Nothing new is being charged. Totals for November and December 2026 can exceed those in reports saved earlier, so request both months again and overwrite the rows you stored.